**Q: Hi! I finally downloaded my Message Batch results from the Claude API and I can see my IDs, but where is Claude's actual reply on each line?**

Look inside `result`. When a request in the batch was processed successfully, its `result` is a `BetaMessageBatchSucceededResult`: it has `type: "succeeded"` and a `message` field of type `BetaMessage`, which carries the model's output. The path on a parsed line is therefore `result.message`.

Check the type first, since errored, canceled and expired results have no `message` field. This Python snippet collects the successful outputs from a saved `.jsonl` results file:

```python
import json

with open("results.jsonl") as f:
    for line in f:
        item = json.loads(line)
        if item["result"]["type"] == "succeeded":
            print(item["custom_id"], item["result"]["message"])
```